Consider three developers working with Claude API tools. One wants every parameter validated before her code uses it. Another needs type-safe function calls. The third maintains a complex tool whose schema contains nested properties. All three needs point to the same feature that builders of agentic workflows use: strict tool use, enabled with `strict: true` in the tool definition. Its type-safety guarantee is tied to the `tool_use` stop reason.